Hannah administers Claude Enterprise for a regional retail chain that has just opened a new head office. She wants the new building's network addresses to be among those her organization accepts, and she assumes she will have to ask Anthropic to make the change for her.

She can do it herself. Anthropic announced on November 5, 2026 that organizations can set up their own IP allowlist in the Claude Console, and that Claude Enterprise admins can manage their own allowlist the same way, without going through Anthropic. An IP allowlist is a list of approved network addresses; requests to covered services from addresses not on it are refused.

As the admin, Hannah adds the new office's addresses to the list directly. The list takes IPv4 and IPv6 addresses or CIDR ranges (blocks of addresses), up to 1,000 per organization. IP allowlists are in beta.